**Q: Getting "Joining meeting timeout" on the Zoom Meeting SDK for Web. What do I check in my environment?**

The Zoom plugin's Meeting SDK forum-questions reference, in Anthropic's knowledge-work-plugins repository, groups that message with "Join meeting failed" and "Browser doesn't support gallery view" and gives one checklist for all three. If you use features that need them, confirm the `crossOriginIsolated` / SharedArrayBuffer requirements. Confirm that the page is served over HTTPS with correct COOP/COEP headers when those are required. Then make sure ad blockers, your CSP (Content Security Policy) or a corporate proxy aren't blocking Zoom assets. The checklist also includes confirming the `passWord` casing, which Web Client View uses.